To count how often her team reaches the staging servers, a QA lead on Linux put a small script named `ssh` at the front of everyone's search path. It records each run. With Claude Desktop, the log shows connections being made but nothing for the later commands and file copies.

That split is expected in Claude Desktop's SSH remote sessions on macOS and Linux. While `sshClientPath`, the setting that pins an `ssh` program, is unset and the first `ssh` on the `PATH` is a script, the script makes the connection. `/usr/bin/ssh` then runs the commands, file transfers, and terminals on that connection, so her script never sees them. With Claude Desktop 4.16336.0 or later, the script must also leave `ssh`'s standard error untouched, or sign-ins that need a prompt fail.